A deployment's own frontend counts as a fifth build of the payload schemas in anthropics/commerce-agents, after the four that the example demos provide. Those schemas belong to the agents' presentation tools and live in `shopping_agent/tools/presentation.py` and `merchant_agent/tools/presentation.py`. Every example app implements them with its own components, keeping one entry per tool in `components/generative/` and the types in `lib/types.ts`. The plumbing for sessions, streaming and rendering is written a single time, in the shared npm package `web-shared`.